**What is left on the checklist when review, domain and homepage drop off**

Imagine crossing items off a prepublication checklist for a Linked billing app in the Claude Platform OAuth beta. Because Anthropic invoices your organization for its API usage (invoiced billing, with no prepaid credits), you can cross off the review, the domain proof and the homepage. One setup item stays on the list and must be finished before you click **Publish app** in the Claude Console: client authentication.